**Agent toolset approval defaults: Claude API versus Amazon Bedrock**

The agent toolset, the built-in tools of Claude Managed Agents, behaves differently by platform. On the Claude API its calls don't wait for approval by default. On Amazon Bedrock (beta) it defaults to the `auto` permission policy, or to `always_ask` where `auto` isn't available, and calls can wait under both. A client written for the Claude API might therefore lack code to handle waiting calls, which it needs on Amazon Bedrock.